**Settings on an environment variable credential**

An environment variable credential in a Claude Managed Agents (beta) vault has two settings that narrow where its secret travels. `injection_location` should allow request headers only. The credential's own `networking` (`Networking` in C# and Go) should be `limited` and name the exact hosts the key is for, leaving out wildcards, shared-hosting domains, and hosts that echo request headers. With `networking` set to `unrestricted`, Managed Agents puts the real secret into requests to any host that the environment lets the sandbox reach.